**Q: What should I give Claude for a funder search, and how do I stop it suggesting people who already fund us?**

For the `/funder-and-grant-research` skill in Claude for Nonprofits, used in Claude Cowork, provide three things: a description of the program you're raising money for, the types of funders or funding opportunities you want, and your list of current funders. Ask Claude to skip anyone on that list. A request can look like this:

```
Can you find funders that fit [program name], and skip anyone who already funds us? I want a short list so I can decide who to approach first.
```

You can get back a short list of prospective funders with the strongest fit first. Check each one against its source link before acting.